Word counts and keyword searches tell Amara nothing about what she cares about. Her prompt drafts onboarding guides for new warehouse staff, and she wants to know whether each guide is complete, helpful and faithful to her instructions. She can't think of a script that measures those things.

A model grader fits here. As Claude Academy's course on Claude with Google Cloud's Vertex AI explains, a model grader uses another AI model, through an additional API call, to evaluate an output. That makes it very flexible. It is useful for assessing response quality, quality of instruction following, completeness, helpfulness and safety. Model graders are also often the easiest type of grader to implement. Amara would send each finished guide in a second API call that asks the grading model to assess it.